A museum's digitization engineer set up a container for an agent built on Claude Fable 5.1, meant to answer curators' questions about intricate antique maps and recorded gallery walkthroughs. The container is a bare base image, and the original files sit on a separate archive drive. What belongs inside it?

Two things. First, the raw visual files: for complex vision work, the container that Claude Fable 5.1 can access should hold the raw images or videos, so the map scans and walkthrough recordings go in. Second, basic image-processing libraries. PIL and OpenCV are examples of the kind to install. The reason for both is that Claude Fable 5.1 does its best work on complex visual inputs when it can analyze, crop, and visually verify in repeated steps, and an agent with this container gets the full benefit.